**So the feed tells me the event's log position. Doesn't that mean the work is done for me?**

*Our plan was to store the index next to each event and call it committed.*

Store it, but don't stop there. In the Access Transparency transparency log (beta), an event that becomes eligible for your Activity Feed is first appended to the log as a leaf, a deterministic serialization of its documented fields. Only then does the feed serve it, carrying `transparency_log_leaf_index`, the event's zero-based position in your log. That number is a pointer. It tells you where to look and proves nothing about what is there. Treat the event as committed only after you verify an inclusion proof, which shows the event is present at that position under a signed checkpoint.